`vaults->archive`, under `$client->beta` in the Anthropic PHP SDK, archives a vault in Claude Managed Agents (beta). A vault is the object that holds credentials for MCP (Model Context Protocol) servers and that sessions attach through `vaultIDs`. The method identifies the vault by a positional argument, the vault ID that `$client->beta->vaults->create` returned as `id`.

```php
$client->beta->vaults->archive($vault->id);
```